Four tools give Claude its access to notes in the macOS Notes app through one extension in the Claude marketplace. Two of the tool names refer to retrieving: `list_notes` and `get_note_content`. The other two refer to writing: `add_note` and `update_note_content`. This set of four is the tool list shown on claude.com for the extension named Read and Write Apple Notes.